`mcp_server_name` is the field that ties an `mcp_toolset` entry to a declared MCP server in Claude Managed Agents. The entry sits in the agent's `tools` list, and the field's value is the `name` that the server was given in `mcp_servers`. A server therefore appears twice in the agent definition, as in this Python SDK example:

```python
agent = client.beta.agents.create(
    name="GitHub Agent",
    model="claude-opus-5-6",
    mcp_servers=[{
        "type": "url",
        "name": "github",
        "url": "https://api.githubcopilot.com/mcp/",
    }],
    tools=[{"type": "mcp_toolset", "mcp_server_name": "github"}],
)
```